A community garden coordinator keeps track of seed varieties and wants to know whether a notes plugin for Claude has tools for groups of entries, in addition to ordinary documents and to-dos.

Craft, the "Notes & second brain" plugin on the Claude Marketplace, provides eight collection tools. Their names fall under three prefixes:

```
collections_list

collectionSchema_create
collectionSchema_get
collectionSchema_update

collectionItems_get
collectionItems_add
collectionItems_update
collectionItems_delete
```

One tool, `collections_list`, is named for collections as a whole. Three are named for the collection schema, with the verbs create, get and update. The remaining four are named for collection items, with get, add, update and delete. The coordinator can note the difference in spelling when reading the list: the first name uses the lowercase prefix `collections`, while the others use `collectionSchema` and `collectionItems`. Together the eight make up a third of Craft's 24 listed tools.